# Workspace, vault, session: which level each Claude Managed Agents rule applies to

Several rules in Claude Managed Agents are easy to recall as numbers yet easy to attach to the wrong object. Sorting them by level prevents that.

**The workspace governs access.** Vaults, the stores that hold an agent's credentials, are scoped to the API workspace. A developer+ role in that workspace is enough to create a vault, attach one or inspect its metadata. The role does not reveal stored secrets, which can be written but never read back.

**The vault bounds credentials.** One vault accepts up to 20 credentials. The maximum is stated for all credential types, so 12 MCP credentials and 8 environment-variable credentials fill a vault.

**The session selects vaults, once.** The `vault_ids` field names the vaults that a session uses, and it is set at session creation. Adding a vault afterward through session update is not yet supported, and a request that includes the field is rejected. A session that turns out to need another vault cannot gain it through an update.

**The session also bounds skills.** Skills are reusable, filesystem-based resources that give an agent domain expertise. Their ceiling is 500 per session, counted once across all of the agents in that session. It is not an allowance that each agent receives separately.

| Rule | Level |
|---|---|
| Who can create, attach and read metadata | API workspace |
| 20 credentials | Vault |
| `vault_ids` | Session, at creation |
| 500 skills | Session, across its agents |